**I assume the Claude Code users at Quantium are just its software engineers. Is that right?**

No, the group is broader than that. Justin Spratt, Executive, AI Partnerships at Quantium, told Anthropic that 600 of the company's Claude Enterprise users were on Claude Code, and he listed four kinds of people among them: data scientists, engineers, consultants and back office team members. Quantium, an AI and data analytics company headquartered in Australia, had rolled Claude Enterprise out to all of its 1,200 employees, so by Spratt's numbers the Claude Code group was about half of the workforce, and it included roles outside engineering.